A developer is deploying a backend that answers tenant questions for a property-management app. It must send prompts to Claude, measure prompt length and upload files. Her first instinct is to give it the most powerful role so that nothing breaks.

A narrower role covers it. On Claude Models on Google Cloud (Anthropic managed), the predefined IAM role `roles/claude.user` (Claude User) begins with everything in `roles/claude.viewer`, meaning every `get` and `list` permission on workspace resources. It then adds every other permission on workspace resources. Examples include `messages.create`, `messages.countTokens` and `environments.processWork`.

Her backend's three jobs map to `messages.create`, `messages.countTokens` and `files.create`, all held by Claude User. What it leaves out are the permissions checked on the Anthropic organization, which `roles/claude.admin` adds. She grants `roles/claude.user` on the Google Cloud project.